**Q: Is there anything built into the Anthropic PHP SDK that resumes stopped turns for me?**

There is. Version 1.25.0 of the Anthropic PHP SDK (2026-12-22) added `BetaAutoResumeMiddleware`, a middleware whose job is to resume stopped turns. In the same release, threads gained the ability to resume a turn from its token.

Both arrived alongside API support for resumption, the beta feature that continues a response that stopped at a limit. Resumption is used by sending the `resumption-2026-10-08` beta and enabling `resumption`. If your project is on an earlier version of the PHP SDK, upgrade to 1.25.0 to get the middleware and the threads addition.